`data` and `next_page` are the two top-level fields in the response of the beta Get Skill Usage endpoint (`GET /v1/organizations/analytics/skills`), which serves organizations on a Claude Enterprise plan. `data` is an array of `BetaAnalyticsSkillActivity` rows holding skill usage metrics. `next_page` is an opaque cursor string for the following page of results, and it is null once no more results remain.